Claude can be on in one Slack channel while the surrounding workspace has it off. Under Claude Tag's settings, a value of `true` on the channel turns Claude on there even if the workspace stores `false`. The on/off switch is a Boolean, and sending null clears it. In the Anthropic Terraform provider, the workspace's copy of this switch is the `enabled` attribute inside `settings` of the `anthropic_beta_claude_tag_slack_workspace` resource:

```terraform
settings = {
  enabled = false
}
```